`client.messages.create` sends a request to Claude in the Anthropic Python SDK. It takes a `model`, a `max_tokens` value that limits the length of that single response, and a `messages` list whose entries have a `role` and `content`:

```python
import anthropic

client = anthropic.Anthropic()
MODEL_NAME = "claude-haiku-4-5"
message = client.messages.create(
    model=MODEL_NAME,
    max_tokens=4096,
    messages=[{"role": "user", "content": "..."}],
)
```

The Claude Cookbook notebook on sampling past max tokens, published May 8, 2024, uses this pattern. Its model, `claude-haiku-4-5`, is the legacy Claude Haiku 4.5.